With `clear_tool_uses_20250919`, one of the two strategies of context editing on the Claude API (beta `context-management-2025-06-27`), old tool results are removed from the transcript. A tool call has a second part, the parameters that Claude wrote in its `tool_use` block. The optional flag `clear_tool_inputs: true` extends the clearing to those parameters too.

```json
{
  "context_management": {
    "edits": [
      {"type": "clear_tool_uses_20250919", "clear_tool_inputs": true}
    ]
  }
}
```